**My trace split in two after the session went idle**

*Hi! Still learning this. I sent one message to my Claude Managed Agents agent, which has async tools. It went idle at `requires_action`, later carried on, and now OpenTelemetry shows two turn spans. Did I accidentally start a second turn?*

Two turn spans don't mean two turns here. In the Claude Managed Agents beta (`managed-agents-2026-04-01`) with async tools, a turn that goes idle at `requires_action` has more than one turn span. The reason is that each turn span covers a single period of the `running` status. The stretch before the idle pause is one period, and the stretch after the agent resumes is another, so each is recorded in its own span while both belong to the same turn.